A parent or student who asks about their information will have the request passed along to the teacher or district, who handles it with Anthropic's help. Anthropic itself gathers nothing straight from students, and the student data it does hold is used only to deliver the service, never sold, shared, or put toward marketing, advertising, or student profiles. These commitments apply to Claude for Teachers, the offering for verified US K-12 educators.